# Troubleshooting: a Claude Fable 5 stream was answered by Opus 4.8, but no fallback event arrived

**Setup.** A Python app streams from Claude Fable 5 with server-side fallback, the beta feature (Claude API and Claude Platform on AWS) in which the API retries classifier-blocked turns on Claude Opus 4.8. It counts fallbacks by watching for a `content_block_start` event whose `content_block.type` is `"fallback"`.

**Symptom.** The final message reports `claude-opus-4-8` as its model, yet the event never fired.

**Cause 1: the block came before any output.** If Claude Fable 5's classifier blocks the turn before anything reaches the client, the stream begins with the fallback model's response. That retry is invisible, and the API emits no fallback SSE event for it.

**Cause 2: the turn was sticky-served.** A sticky-served turn goes directly to the fallback model because an earlier turn in the conversation fell back. Nothing switches within the turn, so there is no `{"type": "fallback"}` block to announce.

**Fix.** Keep the event handler for marking in-stream switch points, and decide who served the turn from `usage.iterations` on the message returned by `stream.get_final_message()`. That check holds in every case.

```python
from anthropic import Anthropic

client = Anthropic()

with client.beta.messages.stream(
    model="claude-fable-5",
    max_tokens=1024,
    messages=[{"role": "user", "content": "Hello, world"}],
    betas=["server-side-fallback-2026-06-01"],
    fallbacks=[{"model": "claude-opus-4-8"}],
) as stream:
    for event in stream:
        if (
            getattr(event, "type", None) == "content_block_start"
            and getattr(event.content_block, "type", None) == "fallback"
        ):
            print("[in-stream switch point]")
    final = stream.get_final_message()

iters = getattr(final.usage, "iterations", None) or []
if any(
    (i.get("type") if isinstance(i, dict) else getattr(i, "type", None))
    == "fallback_message"
    for i in iters
):
    print(f"[fallback model served this stream: {final.model}]")
```